A freelance illustrator spends the first Monday of every month scrolling through her Stripe account for clients who haven't paid, then writing each one a polite nudge. She also reorders printer ink and paper by hand. Claude Duet, a research preview of Claude that you message like a person, covers both chores through three partner services. With Stripe, it checks her account for unpaid invoices and drafts reminder emails that she approves; this runs through the Stripe connector. For supplies, it can pay for purchases she approves with Link, which is Stripe's digital wallet, or with Shop Pay, which is Shopify's wallet. The Stripe connector is separate from Link even though both come from Stripe. Claude Duet is offered by waitlist on Pro, Max, and Ultra plans in the US, India, Indonesia, Brazil, and Japan.